**Setting a forecast before launch**

A product lead has to state, before launch, which model rates could show up when the Claude API retries refused requests elsewhere. Because server-side fallback (beta) bills each attempt at the running model's prices, the answer depends on which models can be used. Spelling them out makes the possible prices known in advance, and in exchange the team takes on updating the choices itself. The place to spell them out is a list of named models in the `fallbacks` field.